Rights is the one key assertion that separates fixed assets from inventory in SOX 404 control work. Both account types call for existence, valuation and completeness, which is the whole list for inventory, while fixed assets add rights as a fourth. This comparison follows the table of key assertions in `audit-support`, a skill in the finance plugin of Anthropic's `knowledge-work-plugins` GitHub repository that supports control testing and audit preparation.